# Allowing every HTTP method to a host in Claude Tag

An allow rule on a Claude Tag Bundle that says nothing about HTTP methods lets only `GET`, `HEAD` and `OPTIONS` through, whereas a block that says nothing refuses all methods. For an allow that includes `POST` and `DELETE` along with everything else, send an explicit null in `match.methods` of the beta Claude API's Create Bundle Domain request. To pick specific methods instead, supply an array drawn from the seven accepted values: `GET`, `HEAD`, `POST`, `PUT`, `PATCH`, `DELETE` and `OPTIONS`.

```json
{
  "action": {"type": "allow"},
  "match": {"hosts": ["example.com"], "methods": null}
}
```